**Is it true that Claude for Manufacturing can take a Fusion model I already have and spin off alternatives to compare?**

It is. Anthropic's Claude for Manufacturing plugin includes a connector to Autodesk Fusion, and with it an engineer can have Claude generate design variations from an existing model. Claude can then score those variations against the targets the engineer has set and draft a decision memo. The benefit Anthropic describes is that engineers get to compare more design options before choosing one. The starting model and the targets both come from the engineer, who also makes the choice.